**Where do I set the endpoint type for Claude on Google Cloud? I expected a dedicated option on the client.**

The region value makes that choice. Claude Models on Google Cloud (Google managed) has three endpoint types, and the SDK client picks one from the region you give it at creation: `"global"` selects global, `"us"` or `"eu"` selects multi-region, and a name such as `"us-east5"` selects regional. In Python:

```python
from anthropic import AnthropicVertex

client = AnthropicVertex(project_id="MY_PROJECT_ID", region="global")
```

With cURL you build the URL yourself, and the endpoint type determines two parts of it: the host and the `locations` segment. The global host, for example, is `aiplatform.googleapis.com`, while regional hosts follow the pattern `{region}-aiplatform.googleapis.com`.